**My assistant forgets everything between chats**

*First project with the Claude API here. Each new conversation starts blank, so whatever Claude worked out yesterday is gone. Is there a built-in way to let it keep notes?*

Yes, the memory tool. It gives Claude a directory of memory files that persist between sessions, and Claude can create, read, update and delete those files. Information saved in one conversation can be retrieved in a later one, so knowledge accumulates over time without all of it sitting in the context window. The tool is available on all Claude 4 and later models, and this `tools` entry enables it:

```json
{"type": "memory_20250818", "name": "memory"}
```

Claude only requests the file operations. Your application needs a handler that runs them and rejects paths outside `/memories`.